The `signature` on a thinking block in the Anthropic PHP SDK is an opaque string, read as `$block->signature` from an `Anthropic\Messages\ThinkingBlock`. Opaque means the application treats it as a value to carry, not one to interpret. Whenever thinking blocks are passed back to the Claude API in a later turn of a multi-turn conversation, the signature must be preserved verbatim.

```php
use Anthropic\Messages\ThinkingBlock;

foreach ($message->content as $block) {
    if ($block instanceof ThinkingBlock) {
        $signature = $block->signature; // keep exactly as received
    }
}
```